**Rejecting tokens meant for other applications**

An LLM gateway that serves Claude Code company-account sign-in (v2.1.347 or later) should turn away tokens that the identity provider issued for some other application. Besides verifying each token's signature, issuer, and expiry, the gateway compares its audience with a short list of allowed values. ID tokens pass only with Claude Code's client ID, or with Claude Desktop's when both apps use the gateway. If the organization switches to access tokens, only the gateway's own assigned audience passes. The audience is read from the token's `aud` claim.